# Design note: a wrapper and log entry for Claude API key revocation

**Goal.** Add a "revoke key" action to an internal admin tool and write one readable log line for each revocation.

**Endpoint.** The tool calls Revoke API Key, `POST /v1/organizations/api_keys/{api_key_id}/revoke`. It belongs to the beta organization part of the Claude API reference, and a successful call returns a `BetaAPIKey` object. The wrapper's response type takes the same name so that its beta status stays visible in our code.

**No undo button.** Revoking ends a key for good, and the action can't be reversed. The interface will offer a confirmation step before the call and will not label the action "pause" or "suspend".

**Version header.** `anthropic-version` is an optional string header for this endpoint. We will send it explicitly with `2026-10-21`, the value used in the documented example request.

**Log contents.** The fields below come from the example response, where `key_type` is `"user"`:

| Log column | Response path | Example |
|---|---|---|
| Hint | `partial_key_hint` | `sk-ant-api03-R2D...igAA` |
| Key type | `key_type` | `user` |
| Creator | `created_by.id` | `user_01WxYzAbCdEfGhJkMnPqRsTu` |
| Principal | `principal.user_id` | `user_01WxYzAbCdEfGhJkMnPqRsTu` |
| Workspace | `scope.workspace_id` | `wrkspc_01AbCdEfGhJkLmNpQrStUvWx` |

The hint is a shortened form of the key, which gives a person reading the log a quick way to recognize it.

**Check the nested types.** Each nested object carries a `type`: `"user"` in `created_by`, `"user_actor"` in `principal`, and `"workspace"` in `scope`. Because these shapes are taken from one example, the wrapper reads each `type` first and extracts the identifier only when the value matches.